**I'm new to OAuth. The library I picked expects a refresh token after login, but signing in with Claude never gives me one. Did I misconfigure something?**

Probably you didn't ask for one. A refresh token lets your app get new tokens later, and signing in with Claude (beta) returns `refresh_token` only if the sign-in included the `offline_access` scope. Enable **Offline access** on your app's **Permissions** tab first, then add `offline_access` to the scopes you request. A newly created sign-in app starts with `openid`, `email` and `profile` turned on.

Once you receive a refresh token, the response also has `refresh_token_expires_in`, the number of seconds left before that refresh token expires. A response without `refresh_token` omits `refresh_token_expires_in` as well, so your parser should treat both fields as optional.